Only the host can change who is allowed to ask Zoom AI Companion questions, so a Windows Meeting SDK app verifies permission before trying. Two conditions have to hold in the partner-built Zoom plugin's example: the check itself returns `SDKERR_SUCCESS`, and the boolean it fills in is true. That check is `CanChangeQuerySetting()`. The active `MeetingAICompanionQuerySettingOptions` value is read with `GetSelectedQuerySetting()`, and a new one is applied on the query helper with `ChangeQuerySettings()`.

```cpp
bool canChange = false;
SDKError err = queryHelper->CanChangeQuerySetting(canChange);
if (err == SDKERR_SUCCESS && canChange) {
    // Set who can ask questions
    queryHelper->ChangeQuerySettings(
        MeetingAICompanionQuerySettingOptions_WhenParticipantsJoin);
}
```